**Works on the laptop, missing in production**

Kwame's inventory agent runs fine from his terminal. Once deployed as a service, it fails at startup because it cannot find the program it needs to launch. His colleague Bea sees the same symptom in her own service.

The Claude Agent SDK spawns a `claude` CLI subprocess, and the cause of "CLI not found at service start" depends on the language. Kwame uses Python, where a container or service manager runs the application with a different `PATH` than his shell, so an install that works locally isn't visible to the process. He checks the `PATH` the service actually receives.

Bea uses TypeScript, which has two causes to check. Either the image build skipped the SDK's optional dependencies, or `pathToClaudeCodeExecutable` points at a file that doesn't exist in the image.